**Q: What key and permissions do I need for Claude Tag Bundle calls?**

Use an Enterprise Admin API key and put it in `ANTHROPIC_API_KEY`. The scope depends on the job. Reading, such as listing Bundles (named sets of access that Claude uses in Slack), takes `read:claude_tag`. Making changes, such as attaching a Bundle to a channel or replacing its instructions, takes `write:claude_tag`. A pipeline that looks up a Bundle's ID and then attaches the Bundle performs a read and a change, so give its key both scopes. The general Claude Tag API prerequisites apply as well, and the API is in beta for Claude Enterprise organizations only.